Graph Maker, Pagespool's plugin in the Claude marketplace, has two components under the "What's included" heading of its listing. One is Pagespool for Chart.js, which connects to api.pagespool.com. The other is graph-maker, described as being for use when someone has numbers and wants to see them as a graph or a chart.